# Worked example: adding a helper to the Anthropic Python SDK

Suppose a contributor to anthropic-sdk-python is adding a helper that reads a file and relies on an optional package. The repository's CLAUDE.md settles each choice along the way.

**One class or two?** The first draft is a single function that branches on `inspect.isawaitable`. The guide rejects that design, along with mode flags. Sync and async are separate classes of the same shape, like `Anthropic` and `AsyncAnthropic`, or `BetaFunctionTool` and `BetaAsyncFunctionTool`. The contributor pulls out the pure logic and writes two thin wrappers. Had the helper worked only async, it would go solely on the `Async*` resource, as `AsyncWork.worker` does, without a sync method that casts the client.

**How does the async side read the file?** It uses `anyio.Path` or `anyio.to_thread.run_sync`. Blocking on `pathlib` I/O and calling `asyncio` directly are both out, because `anyio` lets the helper run under any event loop the client supports.

**Where is the package declared?** Users need it, so it is an extra under `[project.optional-dependencies]`. It does not belong in `[dependency-groups]`, which is reserved for development. When the extra is absent, the helper raises `MissingDependencyError`, which names `pip install anthropic[<extra>]`.

**Which names are public?** Anything importable without an underscore counts as public, documented or not, and must be supported from then on. The shared logic is used only by the SDK, so it stays private.

**What about the type error?** If pyright complains, `# pyright: ignore` is not the first move. In this SDK that comment, like `# noqa` and `# type: ignore`, usually means the code is doing something wrong. The contributor fixes the code or its types first and suppresses only if the checker is the one in error.